**nCino Mortgage LO MCP: An Overview**

nCino Mortgage LO MCP is a plugin in the Claude marketplace. Its users are loan officers, and its purpose is to let them manage their nCino Mortgage pipeline directly from Claude.

The plugin replaces clicking with conversation. A loan officer who would otherwise click through the pipeline can ask Claude to do five kinds of work: search and triage loans, check a loan's status and detail, reassign loans, update borrowers, and check verification status.

The marketplace listing describes three controls that apply to this work. The first is permissions: each action runs against the permissions that the user already has. The second is record keeping: each action is written to the audit trail. The third covers destructive actions, which the plugin flags so that Claude asks for confirmation before running them. According to the listing, this keeps the user's compliance controls intact. The first two controls apply to every action, while the confirmation prompt is tied to the actions flagged as destructive.

The letters MCP in the plugin's name refer to the Model Context Protocol, the open protocol on which the listing says the plugin is built. The listing adds that the plugin connects with no custom integration code, and it summarizes the plugin's security in these words: "Secured with OAuth 2.0 and PKCE, permission-aware, and fully audited."